Tomás manages a media archive stored in Amazon S3 and needs to tell Zoom which recordings to pick up, which to skip and how to reach them. In the Zoom AI Services Scribe API, the `input` object of a batch job (`POST /aiservices/scribe/jobs`) carries that information. The Scribe API reference in the Zoom plugin for Claude lists its subfields:

```
mode
source
uri
manifest
filters.include_globs
filters.exclude_globs
auth.aws.access_key_id
auth.aws.secret_access_key
auth.aws.session_token
```

The `mode` is one of `SINGLE`, `PREFIX` or `MANIFEST`. The `source` is `S3` in the current spec, which matches where Tomás keeps his files. The two filters take globs, which are wildcard patterns, one set for including files and one for excluding them. His AWS credentials go in the three fields under `auth.aws`: the access key ID, the secret access key and the session token.